**Q: What happens after I send an Anthropic API request with MCP servers configured?**

According to Anthropic's May 22, 2025 announcement of the MCP connector, a beta feature it paired with Claude Opus 4 and Sonnet 4, Claude automatically does six things when a request has Model Context Protocol (MCP) servers configured:

1. It connects to the specified MCP servers.
2. It retrieves the available tools.
3. It reasons about which tool to call and what arguments to pass.
4. It executes tool calls agentically until a sufficient result is achieved.
5. It manages authentication and error handling.
6. It returns the response with the integrated data.

The developer does not write client code for these steps.